Andrew Joncas, Syracuse University's Assistant Vice President of Enterprise Data and AI, named two things as evidence that Anthropic's values aligned with the university's. One was Anthropic's open publication of the MCP standard, and the other was its willingness to share unflattering test results. Anthropic's case study adds an example of responsiveness: after the Syracuse team raised a need for enterprise-scale Claude Code quotas, Anthropic came back within a week with a beta program.